**When a refused Claude Fable 5.2 request falls back to another model, am I paying for thinking blocks that model can't even use?**

No. If a conversation leaves Claude Fable 5.2 for a different model, the API removes whichever thinking blocks the new model is unable to read, and those dropped input tokens aren't billed. The request goes through without an error.

It works this way for all three common paths: a classifier refusal fallback like yours, a router switch, and a client-side retry. Claude Fable 5 counts as "another model" here too, since it can't read Claude Fable 5.2's blocks. The practical cost is in reasoning: the model that takes over continues without the content of the blocks that were removed.